**Reading and changing compliance settings for an organization**

An organization's compliance settings sit at one path, /v1/organizations/compliance_settings, which contains no ID. A GET request reads them and a POST request changes them, and either way the result is an `OrganizationComplianceSettings`. In the Anthropic TypeScript SDK, the read is `client.organization.complianceSettings.retrieve`, with empty parentheses, and the change is `client.organization.complianceSettings.update`, with the parameters passed as an object.

```ts
// GET /v1/organizations/compliance_settings
client.organization.complianceSettings.retrieve()
// POST /v1/organizations/compliance_settings
client.organization.complianceSettings.update({ ...params })
```